Picture an admin who has already accepted the Enterprise Frontier Safeguards (EFS) terms for customer traffic and now wants EFS for the company's own employees' projects as well. On Claude Platform on AWS or Claude Models on Google Cloud (Anthropic managed), going back to the Verification Portal is the wrong move. The admin should reach out to the Anthropic account team, which is the route to EFS in an internal organization.